**The `name` field of a plugin in the Plugins API**

`name` on a Claude Enterprise Plugins API plugin object is the plugin's declared name. Its uniqueness is scoped to the marketplace that holds the plugin, so it is not guaranteed to be unique across the organization. Whether it can change depends on ownership. For an organization-owned plugin, `name` is fixed. For a plugin in a member's personal marketplace, `name` changes if that member renames the plugin in claude.ai.